**Q: I already get good month-end results from Claude with a long, detailed prompt. What would a plugin add?**

Detailed instructions do work for many workflows like this. The cost is repetition: your criteria, data sources and output format have to be restated every session, and the output might vary with who is giving the instructions.

A Claude plugin packages the workflow into skills that anyone on the team can run. With a custom plugin, an analyst could type:

```
/monthly-close North America
```

Skills would load your chart of accounts, materiality thresholds, close calendar and narrative standards, and connectors would pull from your data warehouse, so a new analyst gets consistent rigor. A custom /renewal-score or /due-diligence does the same for sales or contract review. Plugins need a paid plan.